**Worked example: Ranking trial sites with Medidata's Predictive Site Ranking**

Consider a team that is an Intelligent Trials customer and is in the middle of protocol planning for a clinical trial. The team has enrollment goals and wants to know which clinical trial sites fit them. This is the situation that Predictive Site Ranking is described as serving. It is one of two sets of tools in Medidata's MCP, listed as a plugin in the Claude marketplace on claude.com, and the other set is Platform Help.

1. **Check the audience.** According to Medidata's marketplace listing, Predictive Site Ranking is for Intelligent Trials customers. The team in this example meets that description.
2. **Check the timing.** The prediction is described as taking place during protocol planning, which is the stage the team has reached.
3. **Identify the goal.** Medidata's listing says the tool lets these customers predict which sites align with enrollment goals, so the team's own goals are the reference point.
4. **Understand the basis of the ranking.** Sites are ranked on three kinds of input: indication, past performance, and various study criteria.

The team is therefore working with a ranking of clinical trial sites, and the ranking is a prediction about alignment with enrollment goals.